Near the end of the quarter, a finance-minded Owner at a logistics startup wants to freeze what the company pays for Claude's automatic fixes on GitHub pull requests. Tomás's plan is simple: turn usage credits off and assume the charges end there.

That plan doesn't work for PR Steward, the Claude feature that pushes commits to address review feedback and attempts to fix failing checks and merge conflicts. Usage credits pay for its work, but billing for PR Steward continues while usage credits are turned off.

PR Steward has its own spend controls, and Tomás can use those. Its monthly limit is in **Organization settings > Usage**, under **Services**, in the **PR Steward** row. Each repository's spend cap and monthly spend limit are in that repository's **Edit** dialog on the **Claude Ship** page, and spend can pass either of those two repository limits before PR Steward pauses or stops.